**Placing and naming a beta helper in anthropic-sdk-typescript**

The wildcard export in anthropics/anthropic-sdk-typescript doesn't resolve a directory, and that limits how a beta helper subpath is laid out. The subpath `helpers/beta/<name>` has to map to one flat file:

```
src/helpers/beta/<name>.ts
```

Naming separates beta from GA as well. A beta helper starts with `beta`, which `betaTool` and `betaZodTool` both show. The GA helpers remain one level up in `src/helpers/`, while the beta ones live in `src/helpers/beta/`.